**Q: When matching behavior with the Claude Code Migration Kit, what counts as the spec, and why should I trust whatever is checking my port?**

The old code is the executable spec. That holds whichever judge you use, whether it is an existing test suite that hits the public surface or a portable parity harness built with `prompts/00b-judge-setup.md`. Trust in the judge comes from validation: it is run against deliberately broken code before anyone relies on it. The judge is set up before Step 1 and does its job in Step 6 (Match behavior). The kit's README expects it to have been running for the whole migration and says in bold, "Keep it running until the end."